**Q: Hi! First week with Managed Agents. What's the minimum I pass in Python to put a new entry in a memory store?**

Three things: the store's ID, a `path` that says where the memory lives in the store, and the `content` itself. A memory store is the beta Claude Managed Agents feature that carries information, such as user preferences, across sessions.

```python
mem = client.beta.memory_stores.memories.create(
    store.id,
    path="/preferences/formatting.md",
    content="Always use tabs, not spaces.",
)
```

Keep in mind that create does not overwrite. If you later want to change this formatting preference, calling `create()` again is the wrong tool. Use `client.beta.memory_stores.memories.update()`, which modifies an existing memory by its ID, available here as `mem.id`.